**Reading the errors from a Claude Tag channel removal**

A 404 on a repeated attempt to remove a Slack channel from Claude Tag is expected, because the identifier stops resolving the moment the first removal returns. A 400 can mean the target is a group direct message, or that the channel has configuration outside what the Claude Tag API manages. These responses belong to the beta Claude Tag API's Remove Slack Channel operation:

```
DELETE /v1/organizations/claude_tag/slack_channels/{id}
```